**How do I get plugins baked into a container image instead of landing in my home directory?**

Build a seed, which is a plugins directory that Claude Code populates at image build time. Set `CLAUDE_CODE_PLUGIN_CACHE_DIR` to the seed path, and installs go there rather than to `~/.claude/plugins`. Add the marketplace first, then install the plugin:

```bash
CLAUDE_CODE_PLUGIN_CACHE_DIR=/opt/claude-seed claude plugin marketplace add your-org/your-marketplace
CLAUDE_CODE_PLUGIN_CACHE_DIR=/opt/claude-seed claude plugin install code-formatter@your-marketplace
```

The result mirrors the layout of `~/.claude/plugins`: `known_marketplaces.json`, `marketplaces/<name>/`, and `cache/<marketplace>/<plugin>/<version>/`. The build path isn't binding, so you can mount the seed somewhere else later.

Two steps remain for runtime: point `CLAUDE_CODE_PLUGIN_SEED_DIR` at the seed, and enable each plugin through `enabledPlugins`.